Two `POST` routes on Claude Models on Google Cloud (Anthropic managed) share a path prefix yet require different IAM permissions:

```
POST /v1/environments/{environment_id}
POST /v1/environments/{environment_id}/work/{work_id}
```

The longer route updates a work item, an action performed by a self-hosted sandbox worker, and the permission behind it is `environments.processWork`. The shorter route updates the environment and is the only one that `environments.update` authorizes. Because the two permissions are separate, holding `environments.update` gives no access to work item updates.